A freelance social media manager sees that every design job for her café client was reported as successful. Can she assume the latte photos are in place?

She cannot, according to the canva-creator skill in Anthropic's small-business plugin. Its gotchas file warns that `status: success` on a Canva autofill job, the request that fills a template's fields, means only that Canva accepted the request and produced a design. It does not mean the design contains the right images. If an `asset_id`, the reference to an image asset, was empty, stale or wrong-typed, the job still returns `status: success` and the design renders default placeholder graphics.

The only way to know is to look at the rendered output. The skill has Claude export each design to a permanent PNG through `POST /exports` (or the `export-design` MCP tool) and check it before presenting.